**Q: How far back does the read vs. write breakdown of connector calls go? Same date for every Claude product?**

The date differs by surface, and classification is forward-only. For the Get Connector Usage endpoint (`GET /v1/organizations/analytics/connectors`, beta, Claude Enterprise plan, `read:analytics` scope), tool calls are sorted into `read_call_count`, `write_call_count` and `unclassified_call_count` starting on these days:

| Surface | Classified from |
|---|---|
| Claude in Office | 2026-05-29 |
| Claude Code | 2026-05-30 |
| claude.ai | 2026-06-01 |
| Cowork | 2026-06-02 |

Cowork has one exception: calls from Cowork clients that predate annotation forwarding land in `unclassified_call_count`. For any day before 2026-05-29, all three fields are null.